"How to prepare for AI-driven code modernization projects," an Anthropic guide, offers a check for a finished certificate, which is the set of conditions every modernization change must meet. The check is whether the reviewers and stakeholders who depend on the codebase would be comfortable merging on the certificate's evidence alone. If they see their own bar in it, the guide says the promotion policy, the tiered path that sets how deeply humans review each change, can be lighter.